**A stop reason for an exceeded context window**

TypeScript code that branches on why a Claude response stopped gained a new case to handle on 2026-07-23: the model's context window was exceeded. Anthropic's TypeScript SDK picked up the value for that case in release 0.114.0, so an application written against earlier versions may have no branch for it. The exact string is `model_context_window_exceeded`.